**Decision guide: which Claude Cowork lesson matches your question?**

The Claude Academy course "Introduction to Claude Cowork" names its lessons by topic, so a specific need usually points to a specific lesson. Find the statement closest to your situation.

*"Claude Cowork should have my background information in place rather than hear it fresh with each task."* Go to "Standing context: Global instructions and projects". The course offers two features for giving Claude Cowork standing context, meaning context that remains in place: global instructions and projects.

*"I have my own way of doing this work, and Claude Cowork should follow it."* The matching lesson is "Skills: Teach Claude Cowork your way". Skills are the feature that the course ties to teaching your way of working.

*"The knowledge belongs to my whole team."* Choose "Plugins: Encode your team's expertise". The course frames skills around your own way of working and plugins around what a team knows.

*"I spend my day in Chrome or in Microsoft 365."* The group "Use Claude wherever you work" has a lesson for each: "Claude in Chrome" and "Claude for Microsoft 365".

*"I built something and want to check it or pass it on."* Look under "Sharing and safety in Claude Cowork". That group includes "Best practices for working safely", "Validating skills for plugins" and "Share what you build with your team".

The first three lessons named above all belong to the group "Make Claude Cowork yours", which opens with "Get better results faster".